**API keys, Members, and Claude Code pages on Claude Platform on AWS**

The **API keys**, **Members**, and **Claude Code** pages of the Claude Console are not available for Claude Platform on AWS. Each has a counterpart elsewhere. API keys are managed in the AWS Console under **Claude Platform on AWS → API keys**. The Members page doesn't apply, because AWS IAM manages access. Claude Code usage appears on the Claude Console **Usage** page.